**Reasons a file can't move from standalone Claude Design, with fixes**

The move review names a reason for each file that can't go from a standalone Claude Design project to Claude. Download the project first to preserve anything you remove.

- "Too large for an artifact": shrink or remove (the list shows size and limit).
- "With a name an artifact can't use": rename.
- "A kind an artifact can't hold": convert or remove.
- "Can't be opened": save again, or remove.
- "With characters that can't be read": fix or remove.
- "Can't go in an artifact": remove.